**We ran Claude Code on Vertex AI before switching to Claude Models on Google Cloud (Anthropic managed). A colleague says I have to delete `CLAUDE_CODE_USE_VERTEX` or the new provider won't be picked up. True?**

Your colleague is mistaken about that variable. `CLAUDE_CODE_USE_VERTEX` can stay set when Claude Code is configured for Claude Models on Google Cloud (Anthropic managed).

Three other variables do need to go if the provider isn't picked up, meaning Claude Code asks you to log in or the `API provider` line in `/status` doesn't contain `on Google Cloud`. They are `CLAUDE_CODE_USE_BEDROCK`, `CLAUDE_CODE_USE_FOUNDRY`, and `CLAUDE_CODE_USE_ANTHROPIC_AWS`, and you should remove them from both your shell and your settings files. In that situation, also confirm that `CLAUDE_CODE_USE_ANTHROPIC_GOOGLE_CLOUD` is `1` and that `claude --version` prints 2.1.307 or later.